Marcus wants Claude to review pull requests on his team's mobile app. While picking repositories on claude.ai, he sees the backend projects listed but not the mobile one, and searching by name finds nothing.

The **Add a repository** dialog in Code Review setup lists only repositories that the Claude GitHub App can access. When a repository is missing from both the list and the search, the fix is to install the app.

The **Install GitHub App** control appears in one of two places. When no repositories are listed, it is a button in the dialog. Otherwise, as in Marcus's case, it sits at the bottom of the dialog's GitHub organization filter menu. Clicking it opens GitHub's install page in a new tab. Installing the app and linking it to the Claude organization requires an Owner of the GitHub organization.